**Static rules for incoming event traffic**

A network administrator at a university, Grace, blocks unknown inbound traffic by default. A research team asks her to let through notifications that wake their agent, and she needs fixed properties to match on.

The webhook delivery profile of the Model Context Protocol (MCP) Events extension, from SEP-3415 (created 2026-10-05, status Final), lists invariants for exactly this. A web application firewall (WAF), API gateway or ingress controller can rely on them:

- The method is HTTP `POST` only.
- The content type is `application/json`.
- Every delivery carries `webhook-id`, `webhook-timestamp`, `webhook-signature` and `X-MCP-Subscription-Id`.

Grace's WAF MAY drop any request that lacks one of those four headers, which works as a cheap pre-filter. The filter does not authenticate anything. HMAC remains the actual security boundary, so the team's receiver must still verify the signature over the raw body.